At a staffing agency, the business development manager has a recurring problem. One person assembles lists of companies to approach, another hunts for phone numbers, a third writes the emails, and the customer database falls behind all of them. He wants the whole chain handled together.

The Unify plugin in the Claude marketplace is meant for this chain. According to its listing, connecting Unify to Claude lets a user run outbound, meaning sales outreach that the seller initiates, end to end. The listing names four steps: build target lists, enrich contacts with verified emails and phone numbers, draft personalized sequences of outreach, and sync it all back to the CRM, the customer relationship management system.

The last step answers his complaint about stale records. He connects the plugin with the "Add to Claude" button on the Unify listing.